When a question-style search of Slack returns only sparse semantic results, Claude is told to try again with key terms pulled from the topic, running a keyword search. The order is fixed: "Use the topic as a natural language question first for semantic results." The tool named for that first search is `slack_search_public`. This two-stage approach makes up the first two steps of `find-discussions`, a command of the partner-built Slack plugin in Anthropic's knowledge-work-plugins GitHub repository.